**Q: Our company runs Claude Desktop as a third-party deployment. I added a folder to my project weeks ago, but Chat can't see the files in it. Is something broken?**

Probably not. Claude Desktop v2.19675.1 (2026-10-05) added read-only access in Chat to project folders for third-party (3P) deployments, but it covered only folders added to a project after that update. A folder you added earlier doesn't become available to Chat automatically. Once you're on v2.19675.1 or later, add the folder to the project again, then start a new chat. Both steps are needed. The access is read-only, so Claude in Chat can read the folder's files but can't change them.